Anthropic Console became Claude Console on September 16, 2025, as part of the unification of Anthropic's developer offerings under the Claude brand. Its new address was platform.claude.com. The announcement said that the console would be available at both platform.claude.com and console.anthropic.com until January 12, 2026, and that the older address would redirect automatically to the new one after that date.